**Q: What can a self-hosted Claude Managed Agents sandbox on Kubernetes reach over the network if I leave the egress settings at their defaults?**

The `cma-sandboxes` Helm chart defaults to `egress.mode: publicInternet`, which allows the public IPv4 internet and cluster DNS. The `cma-sandbox-internet` policy permits everything outbound except 10/8, 172.16/12, 192.168/16, 100.64/10 and the link-local range that holds the cloud metadata server. The `cma-sandbox-baseline` policy allows DNS and, inbound, only the dispatcher.

On `gke` the chart also denies `gke.serviceCIDR`, by default 34.118.224.0/20, the Service range new GKE clusters get, which is public address space. These policies are the whole egress allowance, since the template turns off the Agent Sandbox controller's own managed policy. Your API endpoint and your ranges outside the blocked ones still need listing in `egress.clusterCIDRs`.